**How a Managed Agents agent learns about its mounted memory**

You don't have to tell an agent by hand where a mounted memory store sits or whether it is writable. In Claude Managed Agents, where memory stores (beta) keep documents between sessions, those details reach the agent without extra work, along with the store's display name, its `description`, and whatever session-specific `instructions` you supplied. The platform delivers them as a brief description of each mount, inserted automatically into the system prompt.